**Q: How is the inventory from Claude Security's early reachability audit sorted?**

Exposure comes first. The early reachability audit, stage 2 of the attack-surface-analysis skill in the Claude Security plugin for Claude Code, classifies each path by the boundaries it can be reached before: authentication, victim interaction, and a required protocol state transition. An item that is early against more boundaries ranks higher, and paths that are both pre-authentication and 0-click (needing no victim interaction) sit at the top. Within an exposure tier, items are ordered by how many sensitivity properties they have, such as parsing attacker-controlled input or handling credentials. The complexity measures, such as reachable lines of code and cyclomatic complexity, are applied last.